During a device-code sign-in to an organization's bootstrap server, Claude Desktop users should land on a page that the organization hosts. Landing on the identity provider's device page instead suggests an origin mismatch. The remedy is to serve your own page and federate to the identity provider behind it. The rule involved is that, in device-code mode, the origin of `bootstrapUrl` (the bootstrap server's address) must also be the origin of `verification_uri`.